An engineering director at an online retailer notices that her developers rarely go looking for security flaws in their own code, and the company's deadlines for fixes were written years ago. She wonders whether those rules and rewards should change now that attacks move faster.

This was one of the announced topics of Anthropic's webinar "The State of Cybersecurity: What Frontier AI Changes for Security Leaders," scheduled for Nov 5, 2026. Its list of takeaways included "How to update your security program for faster attacks, including SLAs and incentives that encourage teams to scan for vulnerabilities." SLAs are service-level agreements. Anthropic's stated reason for the topic is that attackers now use AI to find and exploit software vulnerabilities, so security teams face pressure to find and fix them sooner, and that changes how programs set priorities and measure their teams.